**Q: We sometimes show pages to customers, and we have our own templates for controlled documents. How do Claude for Manufacturing command-center pages deal with both?**

Two rules in the plugin's `command-center.md` cover this. Sensitive values follow an audience rule, detailed in `secret-config.md`: a Sales page shown to a customer carries no margin line, while the internal Sales page may include one. For layout, the plugin's house style applies, and pages render according to `artifact-style.md`. The one exception is a controlled document, which keeps the plant's own template instead of the house style.